Every Friday, Lucía copies names from the new-hire list and invites each person to her call center's Claude Enterprise organization. These employees already have the Anthropic app assigned in the company's Identity Provider (IdP), the service that handles their logins, so the chore feels redundant.

Just-in-Time (JIT) provisioning removes it. Once single sign-on (SSO) is enabled, JIT automatically provisions users assigned to the Anthropic IdP app when they first log in, and by default they receive the User role. It is the simplest automated option. Lucía opens the **Organization and access** settings, finds **User provisioning**, and selects "Just-in-Time (JIT)" in place of the default, Invite only. No additional configuration is required.

If she later wants roles or seat tiers to follow IdP group membership, that takes further setup with group mappings. SSO is offered for Team plans, Enterprise plans and Claude Console organizations.